# Step-up authentication in the Claude Compliance API activity feed

Step-up authentication is an additional identity check that a user completes to confirm a sensitive action. The Claude Compliance API reports it through `GET /v1/compliance/activities` in four activity types: two describe the outcome of a check, and two describe passkeys being added or removed.

## Outcomes of a check

When the user completes the check, the feed records `step_up_authentication_succeeded`. Its `method` field names the verification method that was completed and takes one of three values: `"device_key"`, `"webauthn"` or `"unspecified"`.

When the check fails, the feed records `step_up_authentication_failed`. Here `method` has the same three possible values but describes what the user attempted. A second field, `reason`, explains the failure as `"challenge_rejected"`, `"verification_failed"` or `"unspecified"`. The success activity has no `reason` field.

Both outcome activities may include `trusted_device_id`, an identifier of the form `"tdev_..."`. On a success it points to the trusted device that was used, and on a failure to the trusted device that the attempt referenced. It is present only for the device key method.

## Passkeys for sensitive actions

A user who enrolls a passkey for confirming sensitive actions on their account produces a `step_up_credential_enrolled` activity. Removal of such a passkey from a user's account produces `step_up_credential_revoked`. Each carries a `credential_id` string such as `"sucr_..."`, which identifies the enrolled credential in the first case and the removed credential in the second.

The two identifiers appear on different activities. A `tdev_` value names a trusted device and belongs to the success and failure records, while a `sucr_` value names a passkey credential and belongs to the enrollment and removal records.